Roofing crews get their schedules from a Java app that builds one forecast object at startup. To let Claude's requests reach it, a developer was about to stash that object in a static global.

The workaround is unnecessary with the tool runner (beta) in the Claude API's Java SDK, which runs tools when Claude calls them. A `BetaRunnableTool` pairs an input class with a function, and since the function is a lambda, it can use objects from the surrounding application, such as a database client, an API wrapper or an existing `WeatherService` instance:

```java
WeatherService weatherService = new WeatherService();

BetaRunnableTool getWeather = BetaRunnableTool.of(
    GetWeather.class,
    input -> BetaToolResultBlockParam.Content.ofString(
        weatherService.currentWeather(input.location, input.unit)));
```

`WeatherService` is the app's own class, and its `currentWeather` method returns a `String`. `GetWeather` is the input class, with public `location` and `unit` fields. It only holds arguments, while the lambda calls the service.